No date in a message from Anthropic buys extra time on a Safety Case, a request to investigate messages in Enterprise Frontier Safeguards (beta). The 7 calendar days to respond keep running as before. What a Safety Notice (Anthropic's request, warning, or question) does record is the time by which Anthropic would like an answer, or `null` in place of a time. Track the case deadline separately from that requested time, which is stored in the notice's `respond_by` field.